An HR systems administrator, Ingrid, tried to put a batch of new store managers into one team in Claude, and the request ended in an error. She assumed that nothing had happened, yet two of the managers say they are already in.

The Claude Compliance API activity feed records such an attempt as `group_member_addition_failed`, meaning that a request to add members to a group failed:

```
GET /v1/compliance/activities?activity_types[]=group_member_addition_failed
```

The entry gives the group in `group_id`, and its optional `member_ids` array lists the tagged IDs of the members that the request attempted to add. It is a list of attempts, not of people left out. Some of the requested members may have been added before the failure, so this activity does not mean that nobody joined. Ingrid compares `member_ids` with the group's current members to see who is still missing.